Respond first, persist second: that is the order for an always-allow archiving server in Inference hooks. Such a server exists to capture transcripts for a Claude Enterprise organization and returns `{"action": "allow"}` to every request. Since the verdict never depends on storage, there is no reason to hold it back until the frame (the request payload) is written. Sending the allow verdict before saving keeps your round trip out of the user's critical path.